Two days before shipping a tutoring app, a release manager notices that the video code was written months ago from notes. He wonders whether the method names in those notes can still be trusted.

The Zoom plugin's Video SDK React Native 5-Minute Preflight Runbook, in the anthropics/knowledge-work-plugins repository, says to check them. It warns that SDK and API names can drift by version, so current names should be validated against the docs or raw-docs before release.

The official docs it lists are https://developers.zoom.us/docs/video-sdk/react-native/ and https://marketplacefront.zoom.us/sdk/custom/reactnative/index.html. The raw docs are listed as paths in the repo: `raw-docs/developers.zoom.us/docs/video-sdk/react-native/` and `raw-docs/marketplacefront.zoom.us/sdk/video-sdk/reactnative/`. The manager can compare each name in the app against these for the version in use.